**Checking that a failing Bash guard really blocks**

A deliberate error shows whether a `PreToolUse` Bash hook in the Claude Agent SDK blocks on failure. With `onFailure: "block"` on the matcher (TypeScript Agent SDK v0.3.317 or later; `on_failure="block"` in Python v0.2.177 or later), have the callback throw and request any Bash command from Claude. The callback's own error text never reaches Claude. A working setup produces a tool result that includes `failed; blocking because onFailure is "block"`.

```typescript
const checkPolicy: HookCallback = async (input, toolUseID, { signal }) => {
  throw new Error("test failure");
};
```